A wrong resource ID in a request URL brings back a 404 from the Claude API, which C# SDK code catches as `AnthropicNotFoundException`. A credential problem (401) is `AnthropicUnauthorizedException`, and a permission problem (403) is `AnthropicForbiddenException`. The rest of the 4xx set in `Anthropic.Exceptions` pairs 400 with `AnthropicBadRequestException`, 409 with `AnthropicConflictException`, 413 with `AnthropicContentTooLargeException`, 422 with `AnthropicUnprocessableEntityException`, and 429 with `AnthropicRateLimitException`. To treat all 4xx responses alike in a single clause, catch `Anthropic4xxException`.